**Making sure old caps cover full usage before the seat migration**

To keep existing caps from falling short when a Claude Enterprise org moves to the single Claude Enterprise seat, an admin should look at three things beforehand. One is any limit placed on the usage-based seat type. Another is group spend limits, which persist and count all usage. The third is individual caps, which should be increased wherever they are too small for a person's full usage; they appear in Organization settings → Usage under Spend limits by user.